`UpdateComplianceSettings` is the IAM action, granted on `Resource: "*"`, that a principal needs to enable the Compliance API on Claude Platform on AWS. The requirement holds for both methods: turning on the **Compliance API** toggle on the Claude Console Compliance page with the Admin role, and calling Update Compliance Settings with AWS credentials. Afterward the organization creates neither a Compliance Access Key nor an Admin API key. AWS credentials read the Activity Feed, and the calling principal must have the `ListComplianceActivities` action.